The materials for Hana's team-invitation flow are scattered: the spec sits in her downloads, the stylesheet on her desktop, the design tokens somewhere else. She wants Claude Cowork to build a prototype from them and is unsure how to hand everything over.

The answer is a working folder. She drags the flow description or spec, the component library export, the tokens and sample content into one folder on her machine, then points Cowork at it. Her folder might look like this:

```
Prototypes / Invite-Flow
invite-flow-spec.docx
tokens.json
design-system.css
```

Once it is selected, the folder appears in Cowork's chat bar as Prototypes / Invite-Flow. Cowork reads from that folder and writes the prototype HTML back into a subfolder of it, such as `prototype/index.html`.